The crop tool recipe in the Claude cookbook, at https://platform.claude.com/cookbook/multimodal-crop-tool, contains a working definition of an image-cropping tool. Such a tool returns a chosen region of an image, cropped and enlarged. It is recommended for vision work with Claude Fable 5.1 on complex inputs such as dense charts, including cases where running a container for image processing is too much overhead.